Three support tickets land on Dana's desk at a software consultancy, each from a client with a misbehaving Zoom integration. One client gets no notifications, one sees authentication errors, and one receives the same notification repeatedly.

The fast decision tree in the Zoom plugin's webhooks runbook, from Anthropic's knowledge-work-plugins repository, sorts all three:

- **No events received** points to an unreachable endpoint or a wrong subscription.
- **401 invalid signature** points to a raw body mismatch or a secret mismatch.
- **Duplicate events** point to missing idempotency or delayed responses.

Dana tells the first client to check HTTPS reachability and the event subscriptions in the app config. The second should confirm the webhook secret and that the signature uses the unmodified request body. The third should reply faster and make handlers safe to re-run.